`{ type: "disabled" }`, passed as `thinking:` in the Anthropic Ruby SDK, is accepted or refused according to the Claude model and the effort level (`output_config.effort`). Claude Opus 5 accepts it when effort is `high` or lower and answers with a 400 when effort is `xhigh` or `max`. Claude Opus 5.5, Claude Opus 5.6 and Claude Sonnet 5.6 answer with a 400 whatever the effort, since thinking on those three models is always on.